A shift-scheduling tool built on the Claude API keeps assigning a barista to a day she marked as unavailable. The developer has rewritten the prompt twice by guesswork and wants evidence of what is going wrong.

Two checks on thinking, the reasoning that Claude does before answering, help here. The first establishes whether Claude thought at all. He looks for `thinking` blocks in the response's `content` and reads `usage.output_tokens_details.thinking_tokens`.

The second check reveals the reasoning. Many models default to a `display` value of `"omitted"`, which returns thinking blocks with a signature and no text. He sends the same request again with `display` set to `"summarized"` in the `thinking` field and reads the summary. It lets him see where Claude misread the prompt, so the next edit can target the availability wording that caused the trouble.